For a timing experiment on a hiking-trail chatbot, a Python developer wants one batch of test calls processed only in American data centers, so that location stays constant between runs.

On Claude Platform on AWS, the `inference_geo` parameter pins where inference runs for a request. With the Python SDK and Claude Opus 5.6:

```python
from anthropic import AnthropicAWS

client = AnthropicAWS()
message = client.messages.create(
    model="claude-opus-5-6",
    max_tokens=1024,
    inference_geo="us",
    messages=[{"role": "user", "content": "Hello!"}],
)
print(message)
```

`AnthropicAWS` takes the region and workspace from `AWS_REGION` and `ANTHROPIC_AWS_WORKSPACE_ID`. The value `"us"` keeps inference within US data centers and applies a 1.1x pricing multiplier.

Model choice matters if the experiment compares versions: only Claude 4.6 and later models accept `inference_geo`, and earlier models return a 400 error. An organization with a Zero Data Retention (ZDR) arrangement should check that it applies to Claude Opus 5.6 before calling that model.